A stop reason of `tool_use` is the gate for any tool call that your own code executes from a Claude response. The Claude SDK tool runner (beta) can run tools for you, but when you run a call yourself, the check falls to you. It matters because a turn whose output doesn't match your schema, reported as `schema_enforcement_failed` on models later than Claude 5.5, can still hold tool calls, and those shouldn't be run. In Python:

```python
for message in runner:
    if message.stop_reason != "tool_use":
        continue
    # Run the tool call in your own code here.
```